**Are the closing options always the same five?**

A privacy program manager handles intake for many product launches. He worries that every review will finish with an identical menu of follow-ups, whatever the review found.

In the privacy-legal plugin of Anthropic's claude-for-legal repository, the pia-generation skill writes a Privacy Impact Assessment (PIA) and closes with a next-steps decision tree, a list of options from which the lawyer picks. The tree has five default branches:

- draft the X
- escalate
- get more facts
- watch and wait
- something else

The skill calls these "a starting point, not a lock-in" and tells Claude to customize the options to what the skill just produced. The manager can treat the five defaults as a baseline, because the instruction is to fit the branches to the particular assessment rather than repeat the list unchanged.